**Owned and set up: two separate states in Claude Tag**

"Owned" and "set up" describe different things in the Claude Tag API, which is in beta for Claude Enterprise organizations. Owned means that an organization owner connected the Slack workspace in claude.ai and the connection is still active; it covers the workspace and its channels. Set up means that Claude Tag holds a settings record for a given channel or workspace. Only that record gives it an API ID and a place in the API's lists.